Keisha's remote Claude jobs clone her mobile app's repository and push branches without trouble. A friend mentioned that Claude can also fix pull requests automatically, but that isn't working in her repository.

The feature is Auto-fix for pull requests in Claude Code cloud sessions, which are sessions that run on cloud infrastructure. Auto-fix depends on the Claude GitHub App being installed on the repository.

Keisha connected GitHub with `/web-setup`, which sends her local `gh` CLI token to her Claude account. That lets sessions reach any repository the token can access, with or without the app, so cloning and pushing work while Auto-fix's requirement is unmet. The fix is to install the Claude GitHub App on the repository. Installing it also enables Auto-fix for pull requests there. For a second repository, she installs the app on that one too.